The memory summary in Claude's legacy memory experience, still used by a small number of Team and Enterprise organizations, is a synthesis of key insights that Claude creates automatically by summarizing conversations across the chat history, not including chats in projects. It is updated every 24 hours and provides context for every new standalone conversation. Each project has its own separate memory space and dedicated project summary, kept apart from other projects and non-project chats.